**Code review: a compaction loop written with the Anthropic C# SDK (beta)**

The change under review handles a `BetaMessage` named `resp`, returned by `client.Beta.Messages.Create` with the Claude API's beta compaction feature enabled. The submitted code was:

```csharp
foreach (BetaContentBlock block in resp.Content)
{
    if (block.TryPickCompaction(out BetaCompactionBlock? compaction))
        Console.WriteLine($"compaction: {compaction.Content}");   // flagged
}
messages.Add(new BetaAssistantMessageParam { Content = resp.Content });   // flagged
```

**Comment 1: remove the content from the output.** The `Content` of a `BetaCompactionBlock` can hold secrets, and it should be neither displayed nor written to a log.

**Comment 2: report the outcome.** The author wanted to know whether compaction worked. `Content` is null when compaction failed, so `compaction.Content is not null` answers that question without exposing anything.

**Comment 3: the last line does not compile.** The request side expects `BetaContentBlockParam` values, while `resp.Content` holds `BetaContentBlock` values, and the response type cannot be assigned to the param type. C# offers no `.ToParam()` helper for this. Construct each param from the block's `Json` property, which preserves thinking and compaction blocks when the reply is sent back.

The revised version addresses all three comments:

```csharp
using System.Linq;
using Anthropic.Models.Beta.Messages;

foreach (BetaContentBlock block in resp.Content)
{
    if (block.TryPickCompaction(out BetaCompactionBlock? compaction))
        Console.WriteLine($"compacted: {compaction.Content is not null}");
}
messages.Add(new BetaAssistantMessageParam { Content = resp.Content.Select(b => new BetaContentBlockParam(b.Json)).ToList() });
```

Here `messages` is the conversation list that the next request passes as `Messages`.